**Q: I come from ops, where we treat everything as disposable: spin up, use, discard. Same mindset for agents in Claude Managed Agents?**

Not for the agent object. An agent is a persistent resource rather than a per-run parameter, and its lifecycle is "create once, run many, update in place". You create it a single time, start as many sessions from its ID as you need, and update that same agent when the prompt, model or tools change.

The reason is versioning. An agent is a versioned configuration, and creating a fresh one on every run defeats that model: you end up with many unrelated objects instead of one agent with versions. The piece that is dynamic and started per run is the session, through `sessions.create()`.